**Q: In the Zoom plugin's Video SDK for Web example, the recording indicator stays on screen while a cloud recording is paused, right?**

No, the example hides it. The Zoom Video SDK for Web reports cloud recording state changes through the `recording-change` event, and `payload.state` takes values such as 'Recording', 'Paused' and 'Stopped'. The event-handling example in the Zoom plugin for Claude shows the indicator only when the state is 'Recording'. Every other state, 'Paused' included, falls into the `else` branch and removes the indicator:

```javascript
client.on('recording-change', (payload) => {
  const { state } = payload;
  // state: 'Recording', 'Paused', 'Stopped', etc.

  if (state === 'Recording') {
    showRecordingIndicator();
  } else {
    hideRecordingIndicator();
  }
});
```